Flour covers the hands of a bakery owner halfway through the morning's dough. He needs a short slide deck for a wholesale buyer, and he also wants to think aloud about which breads to offer. Typing is out of the question.

Claude's voice mode, where a user speaks with Claude in a chat, fits his situation. According to Anthropic's changelog entry of December 11, 2026, a user in voice mode can give Claude a task, like making a presentation, writing a document or updating a spreadsheet, and keep talking while Claude works on it. The baker can start voice mode in a chat, say that he needs a presentation for the buyer, and carry on discussing his bread range while the presentation is being made. The capability is in beta, on the Pro, Max, Ultra and Team plans.